**When a website asks whether you are human**

A travel coordinator named Devon has Claude comparing hotel rates for a sales conference. One booking site stops the work with a check that asks whether the visitor is human.

In Claude Desktop on third-party (3P), version 20.3155.0 or later, Claude can show a CAPTCHA card in the task at this point. The card names the site that is asking, so Devon knows which hotel site needs attention. He has two choices on the card. **Go to the page** lets him complete the check himself. **Dismiss** has Claude leave the check alone.

The card comes with the app's built-in browser and has no setting of its own. The **Let Claude try** option for CAPTCHAs isn't available in Claude Desktop on 3P, so Devon won't find it there.